`kubectl apply` installs of the Claude Enterprise MCP tunnel stack always run on the **Your own server certificate** option. The check that automatic renewal works doesn't apply to them, so skip it. You set the expiry dates of the server certificate and of its certificate authority (CA), and before those dates arrive you renew the certificate and replace the CA yourself. Letting either expire makes requests through the tunnel fail.